Domain-wide delegation is what a Google service account needs before a Claude Tag Bundle credential can use `subject`, and a Google Workspace administrator grants it. `subject` is optional in a `gcp_service_account_key` credential and takes the email address of a Google Workspace user to act as. When it is omitted, Claude acts as the service account. The field is set through the Claude Tag API (beta, Claude Enterprise organizations only).